**Q: I manage Claude Code for our company, and everyone signs in through a gateway. Will first-run setup still exit if Anthropic's hosts are unreachable?**

Not on v2.1.247 or later, provided managed configuration points at the gateway. Claude Code skips its first-run check of `api.anthropic.com` and `platform.claude.com` when a managed settings file, MDM policy, or policy helper does either of these:

- sets `forceLoginMethod` to `"gateway"`
- sets `forceLoginGatewayUrl` without `forceLoginMethod`

Sign-in then opens on the **Cloud gateway** screen rather than an Anthropic sign-in method. The check is also skipped when a managed settings source exists on the machine but can't be read, because it may hold the gateway configuration.

Before v2.1.247, the check ran under this configuration too and exited with `Unable to connect to Anthropic services` when Anthropic's endpoints were unreachable.